**`memories.create()` in the Python SDK**

`client.beta.memory_stores.memories.create()` writes a new memory into a Claude Managed Agents memory store, the beta feature that holds agent knowledge across sessions. It takes the store ID, a `path` that says where the memory lives, and the `content` to save there. The method sends `POST /v1/memory_stores/{memory_store_id}/memories`. It will not overwrite an existing memory, since that job belongs to update. Here `store` is a memory store that was created earlier.

```python
mem = client.beta.memory_stores.memories.create(
    store.id,
    path="/preferences/formatting.md",
    content="Always use tabs, not spaces.",
)
```